Rewriting a tide-forecast explainer from Python into Go, a developer reaches two leftover pieces: a wrapper that remembers a token until it runs out, and a branch that hands the client a Google credentials object. Neither ports over directly.

The Go SDK client for Claude Models on Google Cloud (Anthropic managed) treats credentials differently from the other SDKs. Its option for supplying tokens is `TokenSource`, which takes an `oauth2.TokenSource`. The Go client caches the token until the token expires, so the remembering wrapper isn't needed. The Python client, by contrast, calls its `token_provider` on every request and leaves caching to the application.

Go also has no option for passing a Google credentials object. The developer has two credential routes: set `TokenSource` when creating the client, or leave it out so the client falls back to Application Default Credentials.